`allowManagedModsOnly` and `forceHotReloadPrompt`, two options of Claude Code's `sec-default` plugin, count as on unless they are absent or `false`. A mistyped `"true"` string or a `1` therefore still turns them on. Values the settings schema rejects behave differently: a `null` or an object in any `pluginConfigs` entry makes the CLI ignore the whole `pluginConfigs` key with a settings warning, and the option reads as unset. From a host, `allowManagedModsOnly` is still read where the rejected value is another one.